A fund's finance reviewer has watched meetings stall because a number on one page of a deal paper disagreed with a number on another. She wants to know which checks Claude is asked to make when drafting with the ic-memo skill from Anthropic's `anthropics/financial-services` repository.

The skill says the financial tables in an investment committee memo should tie, meaning that they agree with each other. It names three checks: that EBITDA (earnings before interest, taxes, depreciation and amortization) bridges, that S&U (sources & uses) balances, and that the returns math is consistent.

Her own review remains necessary. The repository's README says users are responsible for verifying outputs and that the drafts are for review by a qualified professional.